Artifacts, projects, a wiki, users, recommendations and the company all appear in the tool names of one Claude marketplace plugin. Artifacts have three tools, `list_artifacts`, `get_artifact` and `delete_artifact`. The other subjects have one each: `list_projects`, `search_wiki`, `list_users`, `list_recommendations` and `get_company`. All eight tools come with Orion by Gravity, a plugin presented as an autonomous AI analyst.